Less than 0.04% of incidents ended with ransomware encrypting files, and fewer than 0.5% saw lateral movement, in which an attacker reached a second device. All of these cases were detected, so the open question was how fast they could be stopped. A Claude customer case study reports the numbers for nearly two million endpoints protected by eSentire, the managed detection and response provider that investigates threats with Claude on its Atlas platform.